**Q: We shipped caching, a shorter output format and lower effort on the Claude API in a single commit. Cost fell, but so did our pass rate. Which one hurt us?**

From that commit alone, you can't attribute it. The Claude API cost-optimization workflow delivers its changes as one diff per lever, a lever being a single way of cutting spend, so that every movement in cost or quality traces to one cause. Lower effort is the likely suspect, because it is a tradeoff that exchanges cost for intelligence, while caching and output-token hygiene are free wins. To confirm it, split the commit into three diffs and run them against your eval one change at a time, recording cost per task and pass rate, then keep or revert each.